**I've been hunting through the Admin Console for the spot to enter our Azure AI Foundry API key for Claude Desktop and can't find it. Am I missing a menu?**

You aren't missing anything. In Claude Desktop on 3P, the third-party deployment of the desktop app, the API key for Azure AI Foundry inference lives in `inferenceFoundryApiKey`, and that key is not available in the Admin Console. The app labels it "Azure AI Foundry API key". It is a string and has been available since version 1.2581.0. Set it in an MDM (device management) profile or the local configuration file, or return it from a bootstrap server.